Having learned Python years ago, a data engineer named Sofia writes her type hints the older way. She is adding a function to Anthropic's Python SDK and wonders which style to use, and whether to update nearby older lines too.

The `CLAUDE.md` guide in anthropics/anthropic-sdk-python says that new code uses modern syntax and names:

- Unions are written `X | None` and `X | Y`, not `Optional[X]` or `Union[X, Y]`.
- Generics use the builtins `list[str]`, `dict[str, Any]`, `tuple[int, ...]`, `set[str]`, and `type[T]`, not `List`, `Dict`, `Tuple`, `Set`, or `Type` from `typing`.
- Abstract base classes (ABCs) such as `Iterable`, `Iterator`, `Callable`, and `Mapping` are imported from `collections.abc`.

Her second question has a short answer: don't churn existing code just to convert it. Sofia writes her new function in the modern style and leaves the surrounding lines alone.